**Q: The agent executes code I never reviewed. What stops it from calling out to random hosts in the Kubernetes tier of the Claude Agent SDK hosting cookbook?**

Two pieces work together, and they exist precisely because agents run arbitrary code. The Kubernetes tier in anthropics/claude-cookbooks pairs an egress proxy, the outbound relay to Anthropic's API, with a Kubernetes NetworkPolicy. The policy blocks all outbound traffic from agent pods except to the egress proxy on port 443 and DNS on port 53. Attempts to reach the internet, other services or other namespaces are dropped at the network level. The cluster's network plugin (CNI) has to enforce NetworkPolicy for this to hold: kind's default, kindnet, doesn't, so `kind-quickstart.sh` installs Calico.